Halfway through a screen-share, a developer at an architecture studio asks a colleague to generate a key for pulling Claude Enterprise data into an internal portal. The colleague reaches the key form in claude.ai, but the compliance scopes are unavailable. A second colleague cannot see the **API** page under **Organization settings** at all.

Both symptoms have the same two possible causes when creating a Compliance Access Key for Claude's Compliance API.

One is the role. In claude.ai, the organization's primary owner or an organization owner can create these keys, so someone with one of those roles should sign in.

The other is that the Compliance API has not been enabled for the organization. The primary owner enables it on the claude.ai API settings page. If the parent organization is enrolled in Centralized Management, a parent organization owner enables it at admin.claude.com/api-keys instead.